Read-only mounting governs every file that is placed in a Claude Managed Agents (beta) sandbox as a file resource. What the agent receives is a copy: it can read the contents, yet it has no way to alter the file that was originally uploaded. When a modified version is needed, the agent writes it to a new path in the sandbox. For instance, after reading `/mnt/session/uploads/data.csv`, it could save a cleaned version as `/mnt/session/outputs/data_clean.csv`.